A developer contributing a new server to Anthropic's Claude for Healthcare plugin needs somewhere to keep an index file between runs. Her first idea is to save it next to her code, in the folder where the plugin is installed.

The plugin's conventions file, `plugins/healthcare/CLAUDE.md` in the anthropics/healthcare repository, rules that out: "Never write under the plugin install path (versioned cache, wiped on upgrade)." The install path is a versioned cache, so an index stored there would be erased when the plugin is upgraded.

The same file names the place for local data from skills and bundled MCP servers:

```
~/.claude/data/healthcare/<component-name>/
```

Here the component name is her server's name, not the skill's. If `$CLAUDE_HEALTHCARE_DATA` is set, it overrides the parent directory, and her server appends its own name to that directory.